**Worked example: a differential equation sent through the Wolfram MCP Server**

Suppose a user has a complex differential equation to solve and works in an AI environment that includes the Wolfram MCP Server, the server offered by the Wolfram listing in the Claude Marketplace. Solving complex differential equations is one of the example uses that the listing names. The steps below follow the listing's account of how a query is handled, where LLM means the large language model that answers the user.

1. **The query is submitted.** The user states the equation and asks for a solution.
2. **The query is converted.** The LLM works with Wolfram to turn the request into Wolfram Language.
3. **The converted query is evaluated.** Precise evaluation is the stated purpose of the conversion, and it yields what the listing calls exact results.
4. **The response is written.** Those exact results are incorporated into the response, which the LLM provides.

In this sequence the user's question enters at one end and the LLM's response leaves at the other, with Wolfram Language as the form the question takes in between. The resources behind the process are curated data and sophisticated algorithms, which the server makes accessible by integrating Wolfram Language and Wolfram|Alpha.

The listing describes this flow for queries in general, and its other two examples are analyzing chemical structures and querying real-time socioeconomic data. For such work, the listing claims that the server gives the AI the "computational brain" necessary to deliver verified, high-level technical results that can be trusted.